**Q: I'm guessing one action in the Claude API's beta browser toolset handles text boxes, dropdowns and tick boxes alike. Have I got that right?**

Yes. The `form_input` action, whose input type is `BetaBrowserFormInputInput`, sets the value of a form element, and it covers four kinds: input, textarea, select and checkbox. The value to send depends on the element. A checkbox takes a boolean. A select, meaning a dropdown, takes either an option value or the option's text. Ticking a checkbox that an earlier `find` or `read_page` result identified as `ref_7` uses this input:

```json
{
  "target": { "type": "ref", "ref": "ref_7" },
  "value": true
}
```